**Sending answers to server input requests with `prompts/get`**

A client that has answered requests initiated by a Model Context Protocol (MCP) server, such as an elicitation asking for a GitHub username, can include its results in the parameters of a `prompts/get` call. Under version 2026-07-28 the results go in the optional `inputResponses` field, and the same parameters accept an optional `requestState` string. `GetPromptRequestParams` gets both fields, along with `_meta`, by inheriting them from `InputResponseRequestParams`. An `inputResponses` entry looks like this:

```json
"inputResponses": {
  "github_login": {
    "action": "accept",
    "content": {
      "name": "octocat"
    }
  }
}
```